The rules written in `policy.yaml` are not always the rules a sandbox ends up with, as the claude-quickstarts OpenShell demo for Claude Managed Agents warns. Every sandbox's policy can be swapped out for one global policy, and blocked connections can turn into new rules that NVIDIA OpenShell drafts and automatic approval adds. Neither feature is on by default. The component able to override the file is the OpenShell gateway, the local service that creates the sandboxes.